**Does a cached token use up as much Claude API Priority Tier capacity as a normal token?**

No. For organizations with an existing Priority Tier commitment (a legacy offering that is no longer sold), cached tokens draw down input capacity at their own burndown rates:

| Token type | Capacity used per token |
| --- | --- |
| Cache read | 0.1 |
| Cache write, 5-minute TTL (time to live) | 1.25 |
| Cache write, 1-hour TTL | 2.00 |
| Other ordinary input or output token | 1 |

For example, reading 1,000 tokens from the cache uses 100 tokens of capacity, and writing 1,000 with a 1-hour TTL uses 2,000. Burndown rates reflect the relative pricing of token types. US-only inference on Claude 4.6 and later models has its own rate of 1.1.